The `clearance` skill in the IP Counsel plugin (`ip-legal`) of Anthropic's anthropics/claude-for-legal repository warns users how to read a "no obvious conflicts" result. Such a result means only that the triage didn't find anything. It does not mean the trademark is clear. The skill backs the warning with this statement: "Clients have been sued over marks that passed a knockout search."